**Paused workflow run. How do I get it going again?**

Start by working out what paused it, since Claude Managed Agents (beta) has two different fixes for a dynamic workflow run. When the session hit its budget and that paused the run, raise or remove the budget. When your own `user.interrupt` paused the run, send a `user.message` asking the agent to resume. Changing the budget can't be counted on to restart a run that your interrupt paused, so those runs need the message. Order matters if both apply: while the session is `idle` with `budget_reached`, a `user.message` returns 400, so change the budget first and send the message afterward. A message also returns 400 while the session is `idle` with `requires_action`, so answer waiting tool calls before sending it (with async tools, the message is usually accepted).